`build-report.mjs`, the full eval report builder for Claude apps, is run only from the extracted claude-api skill directory, the path shown as "Base directory for this skill" when the skill loads. The project is never searched for a file of that name, and no copy is placed in the project to run from. A builder executes unattended every round under the user's standing approval. The skill directory sits outside the project, where a write still passes through a permission prompt instead of landing silently in the working directory.